Assembled, the support operations company, used Claude internally as well as in its product. Co-founder John Wang said in Anthropic's case study that Claude was used extensively to help train the sales team on the product, and that early on the team used the Claude Slack bot to answer product questions during sales calls. He said this worked so well that Assembled began offering all employees a monthly large language model (LLM) budget. Employees can choose any AI model, though Wang said many prefer Claude for its natural, empathetic interactions.